**Q: I'm new to Claude Code and don't know any plugin names yet. Can I just poke around and see what exists without leaving my session?**

Yes. Run this in an interactive Claude Code session:

```
/plugin
```

The panel has a **Discover** tab, which lists the plugins from your marketplaces (the plugin catalogs added to your Claude Code), and you can search it. By default those include Anthropic's official one, `claude-plugins-official`, which Claude Code adds at your first interactive terminal session unless a managed policy or the `CLAUDE_CODE_DISABLE_OFFICIAL_MARKETPLACE_AUTOINSTALL` variable blocks it.